**Q: I noticed two role types in the Claude platform's workspace endpoints. Going by the names, I'd guess the "no billing" one is just the regular list minus the billing role. Have I got that right?**

You have. In the Claude platform Workspaces API, `NoBillingWorkspaceRole` has four values:

- `"workspace_admin"`
- `"workspace_developer"`
- `"workspace_restricted_developer"`
- `"workspace_user"`

The full `WorkspaceRole` type has five values: these same four plus `"workspace_billing"`. That one string is the only difference between the two types, so every `NoBillingWorkspaceRole` value is also a `WorkspaceRole` value, while `"workspace_billing"` appears only in `WorkspaceRole`.